**Q: We run an app built on LLM calls and agents. Am I right that the Honeycomb plugin has a skill specifically for tracing that kind of application?**

Yes. The skill is `otel-genai-instrumentation`, part of the Honeycomb plugin in the Claude plugin marketplace. It covers instrumenting GenAI/LLM applications with OpenTelemetry for Honeycomb, and its description singles out two topics: content capture and agent failure detection. Its trigger phrases, the request wordings it is meant to respond to, include "instrument my GenAI app" and "add tracing to LLM calls". It is listed separately from `otel-instrumentation`, the plugin's skill for OpenTelemetry SDK setup, custom instrumentation and sending data to Honeycomb.